Fitting several hundred pictures into one Claude API call takes more than staying under the image cap (600 per request, or 100 for models with a 200k-token context window). Shrink the pictures first, for example by downsampling, since many large images can make a request fail below 600 even when they were uploaded through the Files API. Then reference the uploads by `file_id` so the payload stays small. The constraint that often arrives ahead of the image cap is the request size limit: 128 MB on the first-party Claude API, with separate limits on other platforms.